**`AddConsoleExporter()` in an Anthropic C# SDK tracing setup**

`AddConsoleExporter()` makes an OpenTelemetry tracer provider print each span it receives to the console. Combined with a subscription to `com.anthropic.sdk.csharp*`, it gives a minimal setup that shows every span from the Anthropic C# SDK. The provider is built first, and the `AnthropicClient` is created after it with no extra arguments.

```csharp
using Anthropic;
using OpenTelemetry;
using OpenTelemetry.Trace;

using var tracerProvider = Sdk.CreateTracerProviderBuilder()
    .AddSource("com.anthropic.sdk.csharp*")
    .AddConsoleExporter()
    .Build();

AnthropicClient client = new();
```